Six hundred saved chats from a ski-resort concierge on Claude Haiku 5.5 are ready to resend, and the developer calls the exercise free because the replies will be tiny. It is a preserved-thinking test: `drop_block_probe.py` replays captured requests so the Claude API can report which earlier `thinking` blocks no longer match their conversation.

Short replies do not remove the charge. Every request replayed against `/v1/messages` is billed. To estimate the cost, she multiplies the number of requests by their input size and applies current rates, which she should look up fresh instead of quoting from memory. Whoever pays approves the whole measurement budget once, ahead of the first run. Two flags keep that first run small: `--max-requests` and `--max-conversations`. A pass with `--count-tokens --mode error` uses the token-counting endpoint, costs nothing, and can locate breaks beforehand.